**`SendMessage` to Remote Control sessions in Claude Code 2.1.225**

`SendMessage`, which lets Claude Code sessions message each other, can start a conversation with the user's Remote Control sessions on other machines as of version 2.1.225. It addresses them by name, and `ListAgents` shows them in the form `name [ref]`. Previously it could only reply after such a session had messaged first. In addition, a Remote Control recipient that the user already confirmed is never swapped for a same-named session on the local machine when its own list couldn't be checked.